Rippit's listing on the Claude marketplace offers three example prompts for using the data plugin with Claude:

- "Read every support ticket from last quarter and rank the product issues driving the most volume."
- "Upload this CSV of lost deals and tag each one by the reason the customer gave."
- "Compare competitor pricing pages with what customers say about price"